**Q: Cresta: founding year, CEO, funding, customers?**

A: Anthropic's profile of Cresta, published on claude.com on October 5, 2026, gave these figures as of that date. Cresta was founded in 2017, and its CEO was Ping Wu. The company had raised $270M+ and reached $100M+ in ARR (annual recurring revenue). The customers named in the profile were United Airlines, CVS Health, and Marriott. Cresta runs a customer experience platform, and the profile centered on Conductor, the agent builder that Cresta built on the Claude Agent SDK.